Copying the step name shown on the sales board, a junior developer is about to put it into a script that moves a sale forward. The HubSpot plugin's API reference in anthropics/claude-tag-plugins says that a different value belongs there.

In HubSpot, each step of a pipeline is a stage object with four fields: `id`, `label`, `displayOrder` and `metadata`. The stage's `id`, not its `label`, is what gets written into a record: into `dealstage` for a deal, or `hs_pipeline_stage` for a ticket. The developer finds the `id` by listing the pipelines and their stages:

```
GET /crm/v3/pipelines/deals
```

The `metadata` field depends on the object type. For deals it holds `{probability}`, and for tickets it holds `{ticketState}`, whose value is `OPEN` or `CLOSED`.